`CMA_SERVER__API_KEY` and `CMA_STORE__CREDENTIALS_ENCRYPTION_KEY` are the two entries of the Secret `cma-server-keys` in a Kubernetes install of self-hosted Claude Managed Agents. The first is hex, and the second is base64. The server encrypts its stored credentials with the second, and a restored database needs it, so print it and store a copy outside the cluster.

```bash
ENCRYPTION_KEY=$(openssl rand -base64 32)
kubectl -n cma-server create secret generic cma-server-keys --from-env-file=/dev/stdin <<EOF
CMA_SERVER__API_KEY=$(openssl rand -hex 32)
CMA_STORE__CREDENTIALS_ENCRYPTION_KEY=$ENCRYPTION_KEY
EOF
echo "$ENCRYPTION_KEY"
```